**Finding when the Claude Code managed settings mode last changed**

To learn when a Claude Enterprise organization last changed the mode it uses to serve Claude Code managed settings, an administrator calls the beta Claude API endpoint Get Claude Code Managed Settings Configuration. The response carries the time of the latest change as an RFC 3339 date-time string. Code that parses the value has to allow for `null`, which means no mode change has ever happened. The field holding this value is `mode_updated_at`.